Suppose a Claude Enterprise organization with last-activity reporting enabled queries `GET /v1/organizations/analytics/users` (List User Activity in the Claude API, scope `read:analytics`) with `starting_date=2026-03-01` and `ending_date=2026-03-08`. In this date-range rollup mode, a user's most recent active day is drawn from March 1 through March 7, because the start is inclusive and the end exclusive, and nothing earlier than March 1 is ever reported. A single-day request with `date=2026-03-05` instead returns `2026-03-05` itself. Either way, the value is in `last_activity_date`.